**Decision Guide: Which Needs Does Meko Address?**

Meko is a Claude marketplace plugin that stores shared context, its term for agent memory, conversations and knowledge base documents. The questions below match common needs against what Meko's listing claims.

**Would the team otherwise assemble its own storage for agent context?** Meko offers one place for memory, conversations and documents, and says users do not have to stitch them together. The company states that everything works out of the box with natural language and that SQL knowledge is not required. The stored context can be shared across agents and harnesses.

**Does work get interrupted, or move between tools?** With Meko, users can resume their context over time or switch between large language models (LLMs) and IDEs, then pick up where they left off. Meko names three cases where this is helpful: tokens run out, an LLM goes down for a while, or the user wants to use a different AI provider.

**Do teammates need some of the same material?** Agent memory and knowledge base documents can be shared with teammates, and the sharing is selective. A teammate may be an agent or a human. Meko gives the aim as letting everyone work together and learn from each other.

**Does someone need to review an agent's work?** Meko keeps agent traces in a visual portal. These traces let users see what an agent thought or did, both during conversations and during agentic work.

A team that answers yes to any of these questions has a need that Meko's listing addresses directly.